An insurance group's asset-tracking job loops over a config file of subsidiaries and lists each one's Claude add-ons. Some entries fail with `404`, one fails with `400`, and the developer's error handler lumps them together as "not found".

The Plugins API for Claude Enterprise organizations uses the two codes differently on `GET` requests that pass the `organization_id` query parameter. A `400` comes back when the value is neither a UUID nor an `org_` ID, so an entry holding a subsidiary's name needs replacing with the UUID shown in claude.ai's settings.

A `404` has several possible causes. The named organization is not under the key's parent, or the Plugins API is not available to it, or the key cannot read linked organizations and named an organization other than its own. For the last case, the job needs a `read:org_audit` or `read:compliance_org_data` key created for all linked organizations.